# Troubleshooting: An MCP Tool Runs Without Approval or Stays Enabled

**Applies to:** Claude Managed Agents on Amazon Bedrock (beta), with MCP tools served through Amazon Bedrock AgentCore Gateway.

**Symptom.** You added an entry to an MCP toolset's `configs`, the field for per-tool settings, to disable a tool or to hold its calls for approval. The request succeeded, and the entry appears when you read the agent back. The tool is still enabled, or its calls run with nobody approving them.

**Likely cause.** The entry's name doesn't match a real tool. A name in an MCP toolset's `configs` that matches nothing produces no error, so the successful request proves little. An entry takes effect only when it has the tool's exact name. Without that match, the tool uses the toolset's `default_config`. If the policy there is `auto` or `always_allow`, a call that you intended to hold can go through unapproved, and a tool that you intended to turn off can remain on.

**Why names go wrong.** The gateway builds tool names from targets. A target is whatever sits behind the gateway, for example an AWS Lambda function or an MCP server of your own. The naming pattern joins target and tool with three underscores:

```
<target>___<tool>
```

A tool called `search_tickets` on a target called `tickets` is exposed as `tickets___search_tickets`. An entry named only `search_tickets`, or one typed with two underscores, does not match it.

**Fix.** Get the gateway's tool list and copy the exact name into the entry. The update replaces the agent's `tools`, so send along everything else that you want to keep.